**The "Cannot launch Claude Code" notification**

"Cannot launch Claude Code" is a notification from the Claude Code plugin for JetBrains IDEs. It appears when the `claude` command isn't on the PATH. If the Claude Code CLI hasn't been installed, install it, since the plugin doesn't include a copy. If the CLI is installed in a location the IDE can't find, enter its full path, such as `/usr/local/bin/claude`, in the plugin's **Claude command** setting.